A trainer preparing bank support agents gets the same question in every class: once I'm connected to a customer's application, what will I see and what can I do?

The workflow example in the Form Completion Assistant use case, part of the partner-built Zoom plugin in Anthropic's knowledge-work-plugins repository, walks through a Zoom Cobrowse session on a loan form. After joining, the agent sees the form at step 2 with everything visible except the masked fields, SSN and date of birth. Using the pen tool, the agent highlights the SSN field and says, "Enter your SSN." As the customer types, the agent sees only `***-**-****`. The agent next highlights date of birth with "Now your date of birth." The customer completes step 2, moves on, finishes and submits the form, thanks the agent, and the session ends.